# The List Service Accounts endpoint in the Claude API

The Claude API lets an organization see its service accounts through `GET /v1/organizations/service_accounts`, the List Service Accounts endpoint. The call covers the organization that the caller belongs to. It works only with an OAuth access token that carries the `org:admin` scope, and it does not accept Admin API keys.

## Shape of the response

The response is an object with two fields. The first, `data`, is an array of ServiceAccount objects. The second, `next_page`, is a string cursor that points to the following page, or null when no further results exist. Accounts are sorted by creation time with the newest at the top, so the first element of `data` on the first page is the most recently created account in the listing.

## What one account looks like

A sample 200 response contains this entry in `data`:

```json
{
  "id": "svac_01SDCCSbTxrXDpWc1phhtcfK",
  "archived_at": "2019-12-27T18:11:19.117Z",
  "archived_by_actor_id": "archived_by_actor_id",
  "created_at": "2024-10-30T23:58:27.427722Z",
  "created_by_actor_id": "created_by_actor_id",
  "description": "description",
  "name": "ci-deploy-bot",
  "organization_role": "admin",
  "type": "service_account",
  "updated_at": "2024-10-30T23:58:27.427722Z",
  "updated_by_actor_id": "updated_by_actor_id"
}
```

The eleven fields fall into two groups. Five describe the account itself: `id`, `name`, `description`, `organization_role` and `type`. The other six form three pairs of a timestamp and an actor ID, covering creation (`created_at`, `created_by_actor_id`), update (`updated_at`, `updated_by_actor_id`) and archiving (`archived_at`, `archived_by_actor_id`). In this sample the identifier starts with `svac_`, the `type` is `"service_account"`, and the account named `ci-deploy-bot` holds the organization role `"admin"`.